Oskar is the only technical person at a five-person translation agency. A freelancer has moved on, and Oskar wants to remove her from a workspace right now from his terminal, without writing a program for a one-time task.

A single curl command against the Claude API does it. The endpoint is Delete Workspace Member, listed among the beta organization endpoints. Oskar sets three shell variables, `WORKSPACE_ID`, `USER_ID` and `ANTHROPIC_API_KEY`, and runs:

```bash
curl https://api.anthropic.com/v1/organizations/workspaces/$WORKSPACE_ID/members/$USER_ID \
    -X DELETE \
    -H 'anthropic-version: 2026-10-21' \
    -H "Authorization: Bearer $ANTHROPIC_API_KEY"
```

The two IDs are placed in the URL path, and `-X DELETE` sets the HTTP method. The first header is the optional `anthropic-version` header, and the second passes his key as a bearer token. On success, the reply is a small JSON object with `type`, `user_id` and `workspace_id`.